**Q: I replay events in my Python client for Claude Managed Agents async tools. How can I tell a tool call was already answered so I don't redo it?**

Keep a set of closed calls, meaning calls that have a result. The ID field differs by event type: `custom_tool_use_id` on `user.custom_tool_result`, `tool_use_id` on `agent.tool_result` and `user.tool_result`, and `mcp_tool_use_id` on `agent.mcp_tool_result`.

```python
closed: set[str] = set()

def note_result(event) -> None:
    if event.type == "user.custom_tool_result":
        closed.add(event.custom_tool_use_id)
    elif event.type in ("agent.tool_result", "user.tool_result"):
        closed.add(event.tool_use_id)
    elif event.type == "agent.mcp_tool_result":
        closed.add(event.mcp_tool_use_id)
```

Skip any tool-use event whose `id` is in `closed`. Inside a custom tool, check again that `call.id` isn't in `closed` before a step that can't be undone.